A company that makes a meeting-notes assistant already has a zero data retention (ZDR) arrangement. One of its developers is trying out Claude through the company's Google Cloud project and copies a first example whose model is `claude-opus-5-6`. He assumes the existing arrangement covers whichever model he names.

That assumption needs verifying first. Customers with a ZDR arrangement should check that it applies to Claude Opus 5.6 before calling that model on Claude Models on Google Cloud (Anthropic managed), the Claude API that Anthropic runs and customers reach through a Google Cloud project. The order matters: the check comes before the first call to `claude-opus-5-6`, so the developer should confirm the coverage and only then run the example. This step is addressed to customers who have a ZDR arrangement.